A data engineer has nightly jobs scattered across several machines. Some call Claude Code from shell scripts, one is a Python service, and another is written in TypeScript. He needs a checklist so these jobs can still use auto mode after mid-February.

Anthropic's deprecation notice of December 18, 2026 covers scripts and CI. Because auto mode will require server-side safety checks from February 16, 2027, and client-side checks will stop working, he must update Claude Code anywhere he runs this command:

```
claude -p
```

His two programs built on the Agent SDK have separate minimum versions. The TypeScript one needs Agent SDK 0.3.345 or later, and the Python one needs Agent SDK 0.2.192 or later. All of these updates should be done before February 16, 2027.